**Q: We already run an LLM gateway. A colleague told me that means there's nothing to provision for the Claude Office add-in. Is that true?**

Your colleague is right. On the gateway path of the claude-for-msft-365-install setup wizard, no provisioning is involved. The wizard asks for the base URL of your gateway (LiteLLM, Portkey and so on) and its token, and captures them as `gateway_url` and `gateway_token`.

Where the token lives depends on how you issue it. If the token varies per user, it goes in per-user config instead of the manifest, the XML file that you deploy through the M365 Admin Center.